A developer at a furniture retailer merged two of the specialist subagents behind her support bot. The comparison came back mixed: one task about delivery dates scored worse, but only in one of its repeated runs, and the merge never touched that task.

Anthropic's single-agent-loop skill, from the single-agent-loop-kit repository, calls this an unclear result. It arises when `compare.py` says a change scores worse and, in the same output, says the task changed in a single rep (one repetition of the task) and may be noise. If the task is off the changed path and its trace shows no cause, Claude cannot stand behind keep, fix or revert. The skill tells Claude to recommend more reps instead. It raises this at the check-in, the stop where the person decides, and presents it as a paid run with its size and estimate.